Railway says in its Claude Marketplace listing that developers can "run the full stack" on its cloud. The databases and data stores it names are Postgres, MySQL, Redis and MongoDB. For storage, it names volumes and S3-compatible buckets. All six sit alongside the developer's own services, and Railway places them together on private networking.